Marcus moved into an HR manager role at a remote company last month. He wants a quick read on how engaged employees feel, but the tool his engineers use for daily updates looks like something meant only for developers. Is it for him too, and what would he even type?

The tool is Geekbot, an assistant for Slack and Microsoft Teams, and its Claude marketplace listing names his role. It says Geekbot helps engineering managers, people/HR managers, team leads and remote teams. The listing also gives sample requests: "Collect team blockers", "Monitor employee engagement", "Run a pulse survey" and "Submit my daily update". The second and third fit Marcus's goal, so he could begin with those phrasings once Geekbot is connected to Claude. That connection needs a Geekbot paid plan.